**Q: I hardcoded an `elst_` ID in a script, and the ZDR eligibility list download now returns 404. Did we lose access?**

Try a fresh ID first. When downloading Anthropic's zero data retention (ZDR) eligibility list file returns a 404 error, find the newest version again and use its ID. With the Python SDK on the Claude API (beta):

```python
client = anthropic.Anthropic()

page = client.beta.user_profiles.eligibility_lists.list(
    policy="efs_edc_20261119",
    limit=1,
)

for version in page.data:
    file = client.beta.user_profiles.eligibility_lists.download(version.id)
    file.write_to_file("eligibility_list.csv")
```

Two other errors mean the same thing on the listing request and the download request. A 403 error says that the credential lacks the needed role, which is developer or higher. A 503 error calls for trying again.